**Activation returned 400, and there's no error code anywhere in the details. Is the response broken?**

No, that shape is expected. With customer-owned storage on Google Cloud Storage in Enterprise Frontier Safeguards (beta), the Admin API request that activates an External Storage (Anthropic's record of your bucket) returns a 400 with no `error.details.error_code` when Anthropic refuses one of three values: the bucket's region, the project number, or the bucket name. The error's `message` says what to do, so print or log it.

A failed setup check looks different. That 400 carries the code `storage_verification_failed`. If the `message` leads you to change a field in `provider_config`, such as `region` or `bucket_name`, delete the External Storage and register the bucket again. That route is open only before any workspace uses the bucket.